**My 100-ticket test run died partway through when Claude declined one request. How should a Python evaluation handle that?**

Score the declined ticket as wrong and let the run continue. Raising an error suits the deployed classifier, but Anthropic's ticket routing evaluation example returns early instead:

```python
usage = message.usage
if message.stop_reason == "refusal":
    return "", "", False, usage
```

The four values are the summary, the intent, whether the prediction was correct, and the token usage. A refusal gives an empty summary, an empty intent, and `False`, so it counts as a wrong classification and one refusal doesn't stop the evaluation. Keep `usage` in that return statement: some refusals are billed, so the function still reports the tokens for a declined request.